**Q: Our warehouse has several tables that all look like "revenue," and our analytics agent keeps picking different ones. I assume the fix is fewer tables, not more. Is that right?**

Yes, that matches what Anthropic's data team recommends in its June 2026 article on self-service analytics with Claude: fewer, more heavily governed logical models. The team advises curating a small set of canonical, single source-of-truth datasets that are clearly owned, consumption-ready and discoverable, then aggressively deprecating the near-duplicates. Physical rollups and caches still have a place, since they matter for cost and performance. They should, however, derive mechanically from the canonical models and not live alongside them as alternatives. The goal is that an agent searching for a concept finds a single governed answer.